**Q: I'm changing jobs next month. Can my Claude Academy history be transferred to my new email address?**

There is no transfer option today, because Claude Academy attaches learning to your Claude account rather than to an email address. What happens depends on which account holds the history.

If it's on your personal Claude account, it stays with you when you change jobs. If it's on a company-managed account that you're losing access to, it can't be moved, since merging accounts across different emails isn't supported. Completion badges you've already shared can still be verified at their public links.